**Do I need to poll the thread list to learn a new subagent's thread ID in Claude Managed Agents?**

Polling isn't needed, because the primary stream announces new threads. Whenever a session thread is created, a `session.thread_created` event arrives on `/v1/sessions/{session_id}/events/stream`. It includes `session_thread_id`, the ID of the new thread, and `agent_name`, the agent working in it. With that ID you can open the thread's own stream or list its events.

Threads that belong to a workflow run (a program written by the primary thread's agent and run by the server) send the same event, and theirs also carries the run's `workflow_run_id`. That field lets you group threads by run. The field names above are the API and Python spellings; the Java SDK, for example, uses `sessionThreadId` and `workflowRunId`. Managed Agents is in beta.